The working directory of a webhook-triggered self-hosted Claude Managed Agents worker (beta) is set through `workdir`, and the samples point it at `/workspace`:

```python
client.beta.environments.work.worker(workdir="/workspace")
```

Two things must be true of that path before the handler starts. The directory has to exist on the handler host, and the user that the handler runs as has to be able to write to it. On macOS the root volume is read-only, so `mkdir` cannot create `/workspace`; make `~/workspace` and pass its full path, because the SDK doesn't expand `~`.